**Setup finished without complaint, so my `TUNNEL_DOMAIN` must be right. Can I skip bothering an Owner? (Claude Enterprise MCP tunnel)**

A clean run proves nothing about the domain, because the setup component can't detect a wrong one. Ask an Owner to compare the tunnel ID and domain in your deployment with the tunnel's page in claude.ai. With Docker Compose, the values are in `.env`; with Helm, they're in `values.yaml`.

```bash
TUNNEL_ID=tnl_01...
TUNNEL_DOMAIN=abc123.tunnel.anthropic.com
```

The ID starts with `tnl_`, and the domain looks like the example above. For another install of a tunnel that already exists, enter the same ID and domain as that tunnel's.